A legal-research platform offers Claude to law firms, and one firm is winding down its own Amazon S3 bucket. Its administrator tries to wipe every object version, but the deletes under `slab/` are refused, even with full admin rights.

The refusal comes from the bucket policy in the Enterprise Frontier Safeguards (EFS) CloudFormation template for a customer-held bucket:

```yaml
- Sid: NobodyHardDeletesSlabVersions
  Effect: Deny
  Principal: "*"
  Action: s3:DeleteObjectVersion
  Resource:
    - Fn::Sub: "${RetentionBucket.Arn}/slab/*"
    - Fn::Sub: "${RetentionBucket.Arn}/safeguards-data/slab/*"
```

The principal is `"*"`, so no request from anyone can permanently delete a version in those two folders. The bucket's lifecycle rules still remove versions there. To empty the bucket, the administrator has to remove `NobodyHardDeletesSlabVersions` first. The policy outlives the stack, so deleting the stack does not lift the denial. While the bucket is in use with EFS, its policy must stay unedited.